A controller charges Claude spending back to departments by API key, since each department has its own. Her per-key totals leave out the usage that didn't come through any key, and she wants it shown next to the marketing key's figure.

The `api_key_ids[]` filter of the Claude API's beta Get Cost By Dimension endpoint selects usage authenticated by specific API keys (`apikey_...`), whichever identity the usage is attributed to. Adding an empty entry, `api_key_ids[]=`, also matches usage that no API key authenticated.

```
GET /v1/organizations/analytics/cost?starting_at=2026-04-01T00:00:00Z&api_key_ids[]=apikey_...&api_key_ids[]=&group_by[]=api_key_id
```

With `group_by[]=api_key_id`, cost is broken out per key, and usage without a key has a null `api_key_id`. Her spreadsheet import needs to handle that null value.